Code execution on the Claude API is used through `/v1/messages`, the Messages API endpoint, yet it is left out of Anthropic's zero data retention coverage. The reason is its entry in the feature eligibility table, where Anthropic marks it "No". The endpoint alone never settles the question: for both the Messages API and the Token Counting API, a feature is covered only when that table lists it as eligible. This per-feature rule belongs to legacy zero data retention, known as Legacy ZDR.